**Q: I'm hopeless at Bash. Can Claude Code just build that bottom info bar for me?**

Yes. Run the `/statusline` command in Claude Code and describe in plain language what the status line (the customizable bar at the bottom of the interface) should display:

```text
/statusline show model name and context percentage with a progress bar
```

Claude Code then generates a script file in `~/.claude/` and updates your settings automatically, so you don't have to write the script or edit JSON yourself. During setup it may ask for permission to edit files. Approve those file edit prompts when they appear. The command sets up the same pieces you would otherwise create by hand: a script, and a `statusLine` entry in your settings that runs it.